**Q: Started a session with `claude --remote-control`. Can I fork it from the Claude app? Where does the fork run?**

You can, as of Claude Code 2.1.273. That release added forking from the Claude app for sessions started either way: by launching with the flag

```bash
claude --remote-control
```

or by using the `/remote-control` command. The fork runs as a background session on your own computer. In other words, the Claude app is where you start the fork, while the forked session itself runs in the background on the computer you use for Claude Code.